**Older auto mode behavior: instant denials, no stop**

In older Claude Code releases, a response that lacked a server safety verdict had every one of its auto mode actions denied at once. There was no wait ahead of the denial, and auto mode did not end the turn however often the verdict was missing. Newer releases can pause before a `gave no verdict` denial and can halt the turn after repeated misses. The older pattern applied to versions before v2.1.280.